A game studio moves its bug-triage agent onto its own build machines. The code that used to attach the GitHub repository and a crash log to each session is now rejected, although the requests themselves haven't changed.

The cause is the environment type. In Claude Managed Agents (beta), resources are items attached to a session, of type `file`, `github_repository` or `memory_store`. A self-hosted environment, whose `config` is `{"type": "self_hosted"}`, accepts only `memory_store`, and only at session creation. The `file` and `github_repository` types are rejected there.

For these sessions the studio should drop its `file` and `github_repository` attachments, including calls to AddResource (`POST /v1/sessions/{session_id}/resources`, or `client.beta.sessions.resources.add` in Python and TypeScript). If the agent needs a memory store, the studio attaches it in the CreateSession request, `POST /v1/sessions`, which uses the header `anthropic-beta: managed-agents-2026-04-01`.